**How to use the Claude Opus 5.6 prompting guide**

The Claude Opus 5.6 prompting guide pairs specific model behaviors, such as reading too much or calling tools before stating a plan, with patterns that address them. It assumes that prompts already running on Claude Opus 5.5 stay in place. A prompt changes only where one of the described behaviors actually appears. Applications whose prompts were written for a model earlier than Claude Opus 5.5 have a prior step: reading the Claude Opus 5.5 prompting guide first.